# Design note: what a zoom loop costs on the Claude API

The Claude Cookbook zoom tool gives Claude magnified crops of an image on request. This note explains where its cost comes from and how the published cost figures were produced.

**Source of the cost.** Without the tool, a chart question is one request. With the tool it becomes a series, and each zoom call sends the conversation once more together with a new magnified crop. Those extra tokens are the price of the higher accuracy.

**Measured figures.** On Chartography, Surge AI's benchmark of chart-reading questions, a usage sample of 30 questions taken on 2026-07-19 gave these means per question at public API prices:

- `claude-fable-5` cost 0.08 without the zoom tool and 0.95 with it.
- `claude-sonnet-5`, at its introductory price, cost 0.02 without the tool and 0.64 with it.

The model judge that graded the answers was excluded from these costs.

**Caching conditions.** The two kinds of run were not cached alike. The zoom runs used prompt caching. The no-tool runs were single uncached calls, because caching does not apply to a one-shot request. One inefficiency remained in the zoom figures: the loop's wrap-up call misses the cache. An optimized client therefore runs slightly cheaper than the numbers above.

**Using the figures for planning.** Treat them as means from a 30-question sample on one date. The `claude-sonnet-5` values reflect introductory pricing, and the zoom values assume that prompt caching is in use.